# Binding: how Claude thinking blocks relate to successive summaries

A thinking block depends on what came before it. Claude models with preserved thinking, such as `claude-mythos-5-2`, enforce this through the prefix check, which tests earlier thinking blocks against the conversation that produced them. Compaction (beta, header `compact-2026-09-04`) alters that conversation by substituting a summary for older messages. The check accepts the substitution when the API authored the summary, and this is what lets thinking in kept turns, the turns following the compaction block, stay valid.

The subject matters to an application only when two things are true together: it sends thinking blocks back to such a model, and it retains turns after the block or after a summary or cut of its own.

Long conversations compact repeatedly. Consider this sequence:

1. Compaction A yields block A.
2. Claude answers with thinking block T.
3. Compaction B is requested on block A plus some later messages, leaving out the turn with T.
4. Compaction C also leaves that turn out.

Block B covers summary A and every message after it in request B. Whatever request B omitted becomes the kept turns of block B. Because T was produced with block A already in place, it is bound to that block, and it remains valid through B and C as long as they meet the conditions for kept thinking.

One of those conditions concerns the model. B and C must both run on a model with preserved thinking; a compliant C cannot stand in for a noncompliant B. Compaction A happened before T existed, so it does not count against T. A simple policy that satisfies the condition is to compact with the same model the conversation uses.